Rafael runs collaboration tools for a retailer with several Slack workspaces. He is mapping out where Claude's settings originate and asks how a channel gets identified when it sits under a different workspace from the one he is reading.

The Anthropic Terraform provider, in public beta, covers this case in its `anthropic_beta_claude_tag_slack_workspaces` data source. Within `items.sources`, which names the settings level each value comes from, the relevant level is `slack_grid_channel`. Under `items.sources.environment_id`, `items.sources.guest_policy` and `items.sources.instructions`, this level has one read-only nested attribute, `slack`. It holds Slack's own identifiers for the channel under that other workspace.

The shape differs from the `slack_channel` level, which puts a `slack_channel_id` string starting with `slch_` directly on the level. For a Grid channel, Rafael goes one step deeper, to a path such as `items.sources.guest_policy.slack_grid_channel.slack`, and reads `channel_id` and `workspace_id` there.